A fix for a review comment can undo a decision made earlier, and the same finding can turn up again in a later round of review. The Qodo plugin for Claude Code has a safety feature for each case. Detecting that a fix would reverse a prior decision is called oscillation prevention, and findings are deduplicated automatically across multiple review rounds. Both features belong to `qodo-pr-resolver`, the skill that fetches Qodo's review comments on a pull request.